An authentication error in a Claude Code GitHub Actions run on Amazon Bedrock, Google Cloud's Agent Platform, or Microsoft Foundry usually points to the token-based sign-in between the workflow and the cloud. Three things are worth checking: the `id-token: write` permission in the workflow, an exact repository match in the trust configuration's repository condition, and the secret names. The usual diagnosis behind such an error is an OpenID Connect (OIDC) misconfiguration.